Ad spend that is not converting can sit in search terms, keywords or whole campaigns on Google Ads and Microsoft Advertising. Adspirer's Claude plugin, Adspirer Search Ads, has a command that finds such spend and suggests fixes, holding off on applying any of them until the user gives approval. It is invoked as `/wasted-spend`.